**Q: My understanding is that the Key Financials box in a strip profile pairs a table with a chart next to it. Is that how fsi-strip-profile lays it out?**

No. The first-page quadrant layout in the fsi-strip-profile skill, part of the investment-banking plugin in Anthropic's anthropics/financial-services repository, specifies "table OR chart, not both" for that space.

Key Financials is the bottom-left quadrant of the four-quadrant first page. It covers revenue, EBITDA, margins, EPS (earnings per share) and free cash flow, plus valuation: market cap, enterprise value and multiples. Claude is to present that material in one of the two forms. For single-slide profiles, the skill favors a table because it is more space-efficient.